**My design system's files are fine, yet it still won't move from claude.ai/design to Claude. Is there something I can't fix myself?**

Yes, some blockers can only be cleared by an Owner of your organization. Two examples are Design systems being turned off for the organization, and the design system owner's role not including design systems. The first is worth checking on Enterprise plans, where design systems are off by default. Pass the reason along to an Owner, and once it has been fixed, move the design system from standalone Claude Design to Claude again.